A community college instructor, Mr. Adeyemi, teaches students to state plainly how they used AI in their essays. One student assumed that a paper from Anthropic about Claude must have been drafted by Claude, and he wanted to check before using it in class.

The paper in question is the Anthropic Education Report "How people check Claude's work", published on Claude Academy in September 2026. It discloses that it was fully written by a human and revised with the help of AI. Its acknowledgements credit Kristen Swanson with designing the research, leading the analysis and writing the report.

Authorship is separate from the research method. AI had other roles in the study: Anthropic Interviewer, powered by Claude, conducted the interviews, and an LLM coded the transcripts into themes with human review. The writing itself was human, with AI assisting in revision.